Priya maintains a desktop app that lets people add Model Context Protocol (MCP) servers by URL. Today her app has to open a connection to each server just to learn anything about it, and she would like to show users some information first.

The official extension MCP Server Cards addresses this need. It provides HTTP discovery of MCP server metadata, so a client can learn about a server before connecting to it. Its repository is `modelcontextprotocol/ext-server-card`.

Server Cards is at the Beta stage. Real usage is welcome, but any part may still change; breaking changes are expected to be rare and are documented. Its destination, meaning whether it becomes a Stable extension or is promoted into the core specification, is not yet stated. Like every MCP extension, it is disabled by default, so Priya has to opt in explicitly.